"Delete or detach all chats, and try deleting the project again" is the closing instruction of an error that Claude Enterprise callers can meet in the Compliance API. It arrives with status 409 in this form, with the actual project ID in the quoted position:

```json
{"error": {"type": "invalid_request_error", "message": "The \"claude_proj_...\" project cannot be deleted as it has chats attached to it. Delete or detach all chats, and try deleting the project again."}}
```

The body comes from Delete project when a classic claude.ai project (`is_coordinated: false`) has chats attached.